`__CLAUDE_BASH_DONE_` is the prefix of the sentinel, an end-of-output marker, in Anthropic's Python example for the Claude API bash tool. A new UUID completes it on each call:

```python
def execute_command(self, command):
    sentinel = f"__CLAUDE_BASH_DONE_{uuid.uuid4().hex}__"
    self.process.stdin.write(f"{command}\necho {sentinel}\n")
    self.process.stdin.flush()

    output = []
    for line in self.process.stdout:
        if sentinel in line:
            break
        output.append(line)
    return "".join(output)
```

The method writes the command followed by an `echo` of the sentinel, flushes stdin and reads stdout one line at a time. The first line containing the sentinel ends the loop and is never appended. The marker exists because a pipe to a live process never reports end-of-file.